An IT administrator at a logistics firm turns on the company's `commit-rules` plugin for every engineer through managed settings. A colleague asks her what happens if someone also installs a plugin called `commit-rules` from an outside marketplace: whose hooks run?

Claude Code has a fixed rule for two enabled plugins from different marketplaces with the same manifest name. Only one copy holds the name, and that copy's hooks are the ones that run. If the organization's managed settings turn on one of the copies, that copy holds the name. In her setup, the company plugin keeps its hooks and the outside copy's hooks are left out.

On a machine where managed settings turn on neither copy, such as a contractor's personal laptop, the name goes to whichever copy Claude Code loads first.